**Searching a codebase while saving context in Claude Code**

Looking through a codebase uses up context, and on October 15, 2025, Claude Code gained a subagent meant to reduce that cost. Running on Haiku, it was built to search the code efficiently so that context would be saved. This subagent arrived with Claude Code 2.0.17 under the name Explore.